**Helm install of a Claude Enterprise MCP tunnel, but ours is named `docs-tunnel`. Command for the CA's SHA-256?**

On release 3.0.0 or later, when the install doesn't use your own server certificate, this prints the certificate authority (CA) fingerprint for the name `mcp-tunnel`:

```bash
kubectl -n mcp-tunnel get secret mcp-tunnel -o jsonpath='{.data.ca\.crt}' | base64 -d |
  openssl x509 -noout -fingerprint -sha256 | cut -d= -f2 | tr -d : | tr A-F a-f
```

Put `docs-tunnel` in place of `mcp-tunnel`, which appears twice: as the namespace and as the secret. The 64 hexadecimal characters identify the install's CA under **Certificates** on the tunnel's page. Run it for each install before a revocation, since requests fail immediately on installs still using a revoked CA. Before 3.0.0, ask your Anthropic account team and revoke nothing until then.